Following an internal checklist written in early autumn, Yusuf tries to find the settings that govern design work and slide decks in Claude for his economic development office. The page no longer matches the checklist's screenshots, and he wonders whether the options were removed.

They were regrouped. Claude for Government release 2026.11.24.1 changed the **Config** page to show the Design and Slides settings together in a new group named **Artifact types**, which sits under **Product availability**. To reach either setting, Yusuf opens the **Config** page, goes to **Product availability**, and looks in the **Artifact types** group, where Design and Slides both appear. He reviews the two settings there and then corrects the checklist so that the next administrator follows the path **Config > Product availability > Artifact types**.